**How to roll out agentic coding in an organization, following Anthropic's guide**

Anthropic's guide "Scaling agentic coding across your organization" closes its seventh chapter with a recommended order for adoption. The advice reflects insights as of August 2025.

The guide frames agentic coding as a fundamental shift in the way software is built, "from human-written to human-guided development." It also describes agentic coding as a team's "cognitive multiplier." On the question of speed, Anthropic observed that the most successful organizations "aren't those who move fastest, but those who build the strongest foundations."

The recommended steps run as follows.

1. **Start small.** Begin with a pilot group.
2. **Build internal expertise.** Develop knowledge of agentic coding inside the organization.
3. **Create the infrastructure for success.** The guide lists this ahead of any wider expansion.
4. **Scale deliberately.** Use hackathons and internal champions to drive adoption.

The first three steps all come before scaling, which is consistent with the guide's point about foundations. An engineering leader applying the sequence would begin with the pilot group, continue through expertise and infrastructure, and only then widen the rollout. Hackathons and internal champions belong to that final step, where the guide names them as the means of driving adoption.